**How do I see what changed when someone edits our Claude organization's settings?**

Call the Compliance API endpoint `GET /v1/compliance/activities`, which lists compliance activities for the authenticated tenant, and look for `ClaudeOrganizationSettingsUpdated` activities. Each one carries an `updates` array with one entry per changed setting. An entry's `type` string names the setting, for example `artifact_connectors_enabled` or `claude_meetings_enabled`. Those two entries also have `current_value` and `previous_value`, which are both optional and hold either a boolean or null:

```json
{
  "type": "claude_meetings_enabled",
  "current_value": true,
  "previous_value": false
}
```

Write your parser so that it accepts a missing field as well as an explicit null. Results are paginated, and a page can hold fewer than `limit` activities while `has_more` is `true`, so keep paging until `has_more` is `false`.